**Q: How do I declare the fields for a structured output in the Anthropic Ruby SDK? And can I describe them?**

Write a class that inherits from `Anthropic::BaseModel`. Declare each field with `required` or `optional`, giving a name and a type. A field takes a description through the `doc:` option, and the class as a whole is described with a `doc` line in its body.

```ruby
class FamousNumber < Anthropic::BaseModel
  required :value, Float
  optional :reason, String, doc: "why is this number mathematically significant?"
end

class Output < Anthropic::BaseModel
  doc "some famous numbers"

  required :numbers, Anthropic::ArrayOf[FamousNumber]
end
```

Here `value` is a required float, `reason` is an optional string with its own description, and "some famous numbers" describes the `Output` class. Passing `output_config: {format: Output}` then constrains Claude's response to that shape.